# How to deploy Claude for Outlook from its manifest file

Claude for Outlook is an add-in that brings Claude into the Outlook inbox and calendar. It is generally available on Pro, Max, Team, and Enterprise plans. Administrators can deploy it from Microsoft's store. When store deployment does not work for an organization, an IT administrator can upload the add-in's manifest, an XML file, directly.

1. **Get the file.** Download `https://pivot.claude.ai/manifest-outlook.xml` and save it to a secure location.
2. **Open the deployment page.** In the Microsoft 365 Admin Center at admin.microsoft.com, go to Settings, then Integrated apps.
3. **Upload.** Select Upload custom apps, then Office Add-in. Pick the option to upload a manifest file from your device, select the saved file, and upload it.
4. **Set the scope.** The four choices are the entire organization, specific people, specific groups, or just yourself for testing.
5. **Finish.** Review the settings and select Finish deployment.
6. **Grant consent.** Complete the Microsoft Graph admin consent step, the administrator approval that relates to mailbox access. It comes after Finish deployment and is still part of the procedure.

Expect a delay. The add-in can take up to 72 hours to appear for everyone, and people may need to restart Outlook before they see it.

One known Microsoft issue affects the Integrated apps page: it does not recognize admin roles activated through Microsoft Entra Privileged Identity Management (PIM), so deployment fails. Deploy from an admin account whose required role is assigned as permanently active rather than PIM-eligible.